**`BetaManagedAgentsBedrockUserContentBlock`**

`BetaManagedAgentsBedrockUserContentBlock` is the type for a content block in a user message in the beta Managed Agents API on Amazon Bedrock. It is a union, meaning a value takes one of several forms, and a block can be `text`, `image` or `document`.

```
BetaManagedAgentsBedrockUserContentBlock =
  BetaManagedAgentsTextBlock
  or BetaManagedAgentsBedrockImageBlock
  or BetaManagedAgentsBedrockDocumentBlock
```